"Can the record say finished now?" asks the operator of a street-map labeling service. She has decided to abandon a job and doesn't want her board to show an in-between status while the machine answers. The job is a Claude Managed Agents session (beta) on a self-hosted worker.

A forced stop fits. Sending `force: true` to `POST /v1/environments/{environment_id}/work/{work_id}/stop` marks the work item `stopped` immediately, where the default graceful stop holds it in `stopping` until the worker confirms.

Only the recorded state changes sooner. The worker finds out about any stop, forced or graceful, at its next lease heartbeat, so a tool call in progress ends no earlier. She therefore shouldn't read `stopped` after a forced request as proof that the labeling command has quit on the host. The call belongs in tooling outside the worker host, with the organization API key.